**Q: Long responses keep getting closed when our Claude apps gateway pods shut down. Which knob gives them more time?**

There are two, and on Kubernetes and Amazon ECS you raise them together. The first is the drain window, the time that the Claude apps gateway (v2.1.274 or later) gives in-flight requests and streams after `SIGTERM`, 25 seconds by default. Set this environment variable on the gateway container to a positive whole number of milliseconds:

```text
CLAUDE_GATEWAY_DRAIN_TIMEOUT_MS=110000
```

The second is your orchestrator's grace period: `terminationGracePeriodSeconds` on Kubernetes, or `stopTimeout` on Amazon ECS. It defaults to 30 seconds on both. Keep it at least 5 seconds longer than the drain window, plus any `preStop` hook's duration on Kubernetes, or the orchestrator kills the gateway before the drain finishes. Amazon ECS on Fargate caps `stopTimeout` at 120 seconds.